# Header or body: two vault credentials compared

Anthropic's road trip planner quickstart (`managed-agents/roadtrip-planner` in `anthropics/claude-quickstarts`) has a Claude Managed Agents planner that calls two vendor APIs, and the vendors expect their keys in different places. The National Park Service wants its key in a request header, while Windy wants it inside the JSON body.

| secret | host | injected in | how to get it |
|---|---|---|---|
| `NATIONAL_PARK_SERVICE_API_KEY` | `developer.nps.gov` | header (`X-Api-Key`) | free, emailed instantly |
| `WINDY_API_KEY` | `api.windy.com` | body (`"key": ...`) | Windy Point Forecast API, free tier |

**What they share.** Both secrets use the same credential type and live in the same vault. The model never sees either value.

**Where they differ.** Each credential has an `injection_location` field, which controls where in a request a placeholder may be replaced by the real secret at egress, as the request leaves the sandbox. The two credentials carry opposite values, and `agents/setup.sh` hardcodes each to the location that its vendor documents.

**What the sandbox holds.** An agent command can look like an ordinary authenticated call:

```bash
curl -H "X-Api-Key: $NATIONAL_PARK_SERVICE_API_KEY"
```

That environment variable is an opaque placeholder. Egress swaps in the real key when both the host and the location are allowed, so the agent authenticates with keys it never holds.

**How they reach the vault.** The setup script needs the `ant` CLI 2.0 or later among its prerequisites and first runs `ant apply`, which creates the resources and writes every ID to `claude-lock.json` for the app to read. `ant apply` never touches a secret, so `setup.sh` adds the two vendor keys to the vault as credentials afterwards. The quickstarts repository ignores `claude-lock.json` because each reader creates their own resources; the README advises committing it in a project of your own.